A long-haul truck driver has an idea for an app that logs rest stops, but he spends weeks on the road with no laptop. He asks whether a desktop computer is a hard requirement for making software.

With Vibecode it is not. According to Anthropic's case study on the company, Vibecode used Claude to create the first mobile-native app builder, meaning a builder that itself runs as a phone app. The case study says Vibecode enabled software development 100% via mobile app, with no desktop required, and that it eliminated the need for both computers and coding knowledge.

The driver would therefore need two things: his phone and a description of the app. He explains the idea in plain language in the Vibecode app, and Claude turns it into a working mobile application.